**Choosing the exit code for a policy hook**

When a Claude Code hook has to enforce a rule, such as refusing certain Bash commands, the script should end its deny path with `exit 2`. Ending it with `exit 1` is a mistake: if the hook prints no valid JSON, Claude Code treats code 1 as a non-blocking error and lets the action proceed. Only hooks whose failure blocks the action, such as those configured with `"onFailure": "block"`, stop it in that situation.

```bash
echo "Blocked: rm commands are not allowed" >&2
exit 2
```